A zoo's IT generalist wants a plain text list of each keeper's and educator's Claude spend against their monthly cap. His first attempt prints `None` for people who have no cap.

The zoo is on Claude Enterprise, so the Spend Limits API supplies the rows through the Python SDK, given an Enterprise Admin API key with `read:spend_limits` in `ANTHROPIC_API_KEY`:

```python
client = anthropic.Anthropic()

effective_limits = client.beta.organization.spend_limits.effective.list(limit=20)

for effective_limit in effective_limits:
    scope = effective_limit.scope
    if scope.type == "user":
        amount = effective_limit.amount or "unlimited"
        print(f"{scope.user_id}: {effective_limit.period_to_date_spend} of {amount}")
```

The `scope.type == "user"` check comes before `scope.user_id` is read. A null `amount` on an effective row means no limit, and `or "unlimited"` turns it into a readable word. Both figures are strings in minor currency units, so `"50000"` is $500.00 USD.